An alias like `anthropic-cmek` is fine as a label on an AWS KMS key, but its ARN won't work when you add that key on Claude Platform on AWS. Anthropic turns away alias ARNs along with multi-Region keys. What the Claude Console needs for CMEK (customer-managed encryption keys) is the key's own ARN, which you can copy by opening the key under **Customer managed keys** in the AWS KMS console. Provide it in the **KMS key ARN** field, either by selecting the key or, if it isn't listed, through **Enter ARN manually**.